In TypeScript, `AnthropicGoogleCloud` is the beta client class for Claude Models on Google Cloud (Anthropic managed), the Claude API that Anthropic operates and that is reached through a Google Cloud project. It is a named export of its own npm package, `@anthropic-ai/google-cloud-sdk`.

```bash
npm install @anthropic-ai/google-cloud-sdk
```
```typescript
import { AnthropicGoogleCloud } from "@anthropic-ai/google-cloud-sdk";

const client = new AnthropicGoogleCloud();
```

The constructed object accepts the same calls as the standard Anthropic client, within the platform's feature limits.